**`deniedMcpServers` URL entries in Claude Code 2.1.318**

`deniedMcpServers` holds entries that block MCP servers in Claude Code. Version 2.1.318 (November 4, 2026) widened what its URL entries block. They began to cover Anthropic-provided servers whose upstream URL matches the entry. They also began to cover connectors in cloud sessions and on self-hosted runners, where the session is given the connector's own URL. Outside that case a URL entry is not the way to block a connector, and the connector has to be denied by name.